From up to two months down to five minutes or less: that is how far the time to answer a real-world evidence question fell at Bristol Myers Squibb, according to Anthropic's case study "Speeding up new medicine discovery," whose results summarize it as "~2 mo → ~5 min." The pharmaceutical company subscribes to 30 to 40 external databases of medical records and claims, and the shorter time came from having Claude work across them.